After a client call, three outputs can come from the transcript in a single pass: a client summary, a recap email and CRM tasks. Anthropic's Claude for Financial Advisors plugin handles that with its Post-meeting notes and follow-up skill. Before the meeting, an advisor can review one brief that gathers holdings, recent account activity and open items from earlier meetings out of connected systems, which is the job of the Pre-meeting prep skill.